Dana's clinic-booking app renews a user's Zoom connection successfully once, and the second renewal fails with error 4735 "Invalid refresh token". The partner-built Zoom plugin's token-lifecycle guide lists the usual cause as a common mistake: the app saved only the new access token after the first refresh. Zoom issues a new refresh token with every refresh and invalidates the previous one, so the database was left holding a dead value. The faulty line looks like this:

```javascript
await updateUserTokens(userId, { access_token });
```

The fix is to read both tokens from the response and write both:

```javascript
const response = await refreshToken(old_refresh_token);
const { access_token, refresh_token } = response.data;

await updateUserTokens(userId, {
  access_token,
  refresh_token
});
```

Users already hitting 4735 must re-authorize the app.